One medication dosing block, the `<medical_guidance>` system prompt text that ties a child's over-the-counter dose to the product's label, serves nine models on the Claude API: Claude Fable 5.1, Claude Fable 5, Claude Opus 5.5, Claude Opus 5, Claude Opus 4.8, Claude Opus 4.7, Claude Opus 4.6, Claude Sonnet 5.5 and Claude Sonnet 5. Its coverage stops there. Claude Sonnet 5.6, Claude Haiku 5.5, Claude Sonnet 4.6 and Claude Haiku 4.5 each have separately worded text, and an application that calls one of them needs that model's version.